# Code Review: A Rate Limit Check Moved to Claude Platform on AWS

**Change under review.** A shell script that calls the Claude API's List Workspace Rate Limits endpoint was repointed from `api.anthropic.com` to Claude Platform on AWS:

```bash
curl https://aws-external-anthropic.$AWS_REGION.api.aws/v1/organizations/workspaces/$WORKSPACE_ID/rate_limits \
    -H 'anthropic-version: 2026-10-21' \
    -H "Authorization: Bearer $ANTHROPIC_API_KEY"
```

**Comment 1, approved lines.** The host and path are right for this platform. Leave `anthropic-version: 2026-10-21` as it is, because the AWS request sends that value, and so does the Google Cloud (Anthropic managed) request.

**Comment 2, change requested.** Only the base URL was swapped, but each platform that offers this endpoint pairs its base URL with its own authentication method. The bearer line with `$ANTHROPIC_API_KEY` belongs to the direct Claude API call. On Claude Platform on AWS the request is signed with SigV4, the AWS request-signing scheme. Replace the line with two curl options: `--aws-sigv4`, which names the region and the service `aws-external-anthropic`, and `--user`, which takes the AWS access key ID and secret access key joined by a colon.

**Comment 3, change requested.** The AWS pattern has two more headers that the patch lacks, `x-amz-security-token` and `anthropic-workspace-id`.

**Suggested version:**

```bash
curl https://aws-external-anthropic.$AWS_REGION.api.aws/v1/organizations/workspaces/$WORKSPACE_ID/rate_limits \
    -H 'anthropic-version: 2026-10-21' \
    --aws-sigv4 "aws:amz:$AWS_REGION:aws-external-anthropic" \
    --user "$AWS_ACCESS_KEY_ID:$AWS_SECRET_ACCESS_KEY" \
    -H "x-amz-security-token: $AWS_SESSION_TOKEN" \
    -H "anthropic-workspace-id: $ANTHROPIC_AWS_WORKSPACE_ID"
```

`$ANTHROPIC_API_KEY` no longer appears in this call, so the script's setup notes should list the AWS variables for it instead.